**Reading several lines of user text in a Claude Code mod**

Text that a user spreads over several rows of a Claude Code mod's field arrives in the mod's code in one piece, with `\n` between the lines. Both `onInput` and `onSubmit` of a multi-line `Input` get it in that form, so a mod that wants separate lines can split on the newline character:

```javascript
let lines = []

Input({
  key: 'note',
  label: 'Note',
  rows: 4,
  onSubmit: (text) => {
    lines = text.split('\n')
  },
})
```

The field is multi-line when `rows` is at least 2, in the terminal or Desktop app on Claude Code v2.1.301 or later.